**I ran a test of my Claude skill and have the output in front of me. What do I do with it now, and what if it already looks fine?**

Improve it by hand. Paste the output into a document and keep editing until it reads the way you wanted it to. That edited version is what you later show Claude, so that it can suggest changes to the skill, which is the set of written instructions Claude opens when a job matches it. If the output needs no edits because it is already as good as you hoped, give the skill a harder input and run it again.